**What's in the `cost` object, and why does it hold two different money values?**

Rows from `GET /v1/organizations/analytics/cost`, the cost endpoint of the beta Usage and Cost Analytics API, have four fields under `cost`:

- `amount`: the cost once discounts are applied, but before any credits.
- `list_amount`: the same usage valued at list prices.
- `currency`: always `"USD"`.
- `requests`: the request count, which is `null` when you group by `cost_type` or `token_type`.

The two money values show you list price next to discounted price. A row with `"list_amount": "51600.000000"` and `"amount": "41280.000000"` means $516.00 at list and $412.80 after discounts, because both are decimal strings in cents. Credits haven't been subtracted from `amount`.